**A usage report with only a `null` `user_profile_id` row**

`group_by[]=user_profile_id` normally gives one row per end customer's user profile with usage, plus a `null` row for usage that named none. The report comes from the Usage and Cost Analytics API, which is in beta, and covers the Claude API and Claude Models on Google Cloud (Anthropic managed). If `null` is the only row, the report might be leaving out your user profiles. Turn to checks that don't rely on it: count in your own logs, test each code path with a malformed and a real ID, spot-check the Claude Console **Logs** page (Claude API only), or ask your account team.